Workspace settings remain as they were after two related save errors in the Claude Console when you select an Amazon S3 bucket for Enterprise Frontier Safeguards (beta). One says the review must be off; the other says Anthropic doesn't offer it for data in your own storage. Getting past them takes Anthropic's approval to switch the review off and an organization policy that doesn't demand it. Both errors concern Anthropic Human Review.